Eight prompts, ready to be pasted into Claude Code, drive a language migration from the first feasibility check to the cleanup after parity. The first is 00-feasibility, which produces a read-only report with a verdict on whether to migrate. Next comes 00b-judge-setup, which builds a portable parity harness. The last is 06-post-parity, which burns down deferred `BUG(port)`, `TODO(port)` and `PERF(port)` markers. All eight live in the `prompts/` directory of the Claude Code Migration Kit.